**Q: The Pending label on my customer's user profile is gone and nothing replaced it. How do I confirm EFS approval, and how long does it normally take?**

Confirm it through the API. For Enterprise Frontier Safeguards (EFS), the Claude Console displays **Pending** or **Rejected** and shows nothing for an approval. Retrieve the user profile with `GET /v1/user_profiles/{id}` and read `programs.efs` (`Programs.Efs` in C# and Go). With the Python SDK:

```python
client = anthropic.Anthropic()

profile = client.user_profiles.retrieve(profile_id)

print(profile.programs)
```

Anthropic's decision usually arrives within seconds. Marking a customer as eligible doesn't guarantee the result, because Anthropic can still decline a customer you marked.